**A sandbox for an agent that reads untrusted pages**

Saved credentials, sensitive files and internal networks should all be out of reach when Claude browses the open web, where pages can contain manipulative text. The recommended setup is a container or virtual machine dedicated to the job, granted as few privileges as possible, and started with a new, credential-free profile. It houses the browser together with the executor, which is the code that performs Claude's calls. Companion tools get equivalent confinement. These are the hosting precautions for the Claude API's browser use tool, `browser_toolset_20260801`.